`kubernetes/chart` is deployed once per environment when you restore a self-hosted Claude Managed Agents database on Kubernetes. It is the sandbox chart, and deploying it restarts the dispatcher. In the command below, `cma` as the Helm release name, `cma` as the namespace, and `cma-values.yaml` as the sandbox values file each change to that environment's own value.

```bash
helm upgrade cma kubernetes/chart --namespace cma -f cma-values.yaml --wait
```

The deployment permanently deletes the `/workspace` files of sessions created since the backup.